A language-tutoring app is retiring its old Spanish tutor. Some learners are midway through lessons, and the team wants them to finish undisturbed while nobody new gets the old setup. One engineer also suggests switching it off "just for the weekend" as a trial.

Archiving in Claude Managed Agents (beta) suits the retirement but not the trial. Calling `POST /v1/agents/{agent_id}/archive` (ArchiveAgent) makes the agent, the tutor's saved configuration, read-only. Existing sessions continue, so lessons in progress carry on, and new sessions cannot reference the archived agent.

Archive is the terminal state for an agent, and no unarchive exists. For a weekend pause, the app should simply stop creating sessions against that agent. For the final retirement, the TypeScript SDK method is `client.beta.agents.archive`, which sets the `managed-agents-2026-04-01` beta header itself.